The "roughly 30 percent" token increase on Claude Fable 5, 5.1 and 5.2 and Claude Mythos 5, 5.1 and 5.2 is an approximation relative to models before Claude Opus 4.7. Its exact size depends on the content being counted. To get the real figure, count one request with the current model and again with the target model, then compare the two `input_tokens` values. In the Anthropic Python SDK:

```python
client = anthropic.Anthropic()

for model_id in ["claude-opus-4-6", "claude-fable-5-2"]:
    response = client.messages.count_tokens(
        model=model_id,
        messages=[{"role": "user", "content": "Hello, Claude"}],
    )
    print(model_id, response.json())
```